Finding the last four weeks of CEO updates takes a query written in days. In the email-agent demo from `anthropics/claude-agent-sdk-demos`, the TypeScript CEO summary action builds the Gmail-style string `from:sarah.chen@company.com subject:"Weekly Update" newer_than:${weeksBack * 7}d`, so a `weeksBack` of 4 becomes `newer_than:28d`. The sender there is only a stand-in for the CEO, written directly into the code rather than passed as a parameter. The handler, meaning the function that executes the one-click action, then awaits the search method on its `ActionContext`:

```typescript
const emails = await context.emailAPI.searchWithGmailQuery(query);
```